**Seeing a member's progress in a Claude Academy course**

How far has a particular member of an organization progressed in a particular Claude Academy course? The Claude API represents that information as an Academy Enrollment. One enrollment covers exactly one member and one course. An organization reads them through List Academy Enrollments, an endpoint documented among the beta organization endpoints of the Claude API reference and called like this:

```
GET /v1/organizations/academy/enrollments
```